# Questions from gateway operators about Claude Code model discovery

Gateway model discovery is the optional startup request that Claude Code makes to `/v1/models` on an Anthropic Messages-format gateway, enabled with `CLAUDE_CODE_ENABLE_GATEWAY_MODEL_DISCOVERY=1`, to add models to the `/model` picker.

**Why do some discovery requests in our logs have two credential headers and others one?**
The client version is one cause. Claude Code v2.1.248 and later includes `Authorization` and `x-api-key` together, dropping whichever has no resolved value. Earlier releases choose between them: `Authorization` if `ANTHROPIC_AUTH_TOKEN` is set, and `x-api-key` if it isn't.

**Can a developer override one of those headers?**
Yes, through `ANTHROPIC_CUSTOM_HEADERS`, whose headers are all sent on the discovery request. If a custom header shares a name with a built-in one and its value isn't empty, it takes the built-in header's place. Names are compared without regard to case, so `X-API-Key` replaces `x-api-key`. The exception is company sign-in, where Claude Code drops custom versions of `Authorization` and `x-api-key`.

**Our endpoint was down this morning, yet a developer still saw our models. How?**
A failed request makes the picker fall back to the list cached on the previous startup, or to the built-in model list. A gateway that doesn't implement `/v1/models` triggers the same fallback.

**Where is that cache, and when does it update?**
Claude Code refreshes it at every startup. Look for `~/.claude/cache/gateway-models.json`, or `%USERPROFILE%\.claude\cache\gateway-models.json` on a Windows machine. For a developer who has set `CLAUDE_CONFIG_DIR`, the cache is under that directory instead.